**`read_page` (browser toolset, beta Messages API)**

`read_page` belongs to the browser toolset in the Claude Platform's beta Messages API, and `BetaBrowserReadPageInput` is its input type. The tool returns a structured accessibility tree of the page, or of just the subtree rooted at the element given in `ref`. Elements in the tree carry references such as [ref_7], and later browser actions can use those references as their targets.

```json
{ "type": "tool_use", "id": "call_2", "name": "read_page", "toolset_name": "browser", "input": {} }
```